**Worked Example: One Contributor, Two Pieces of Work**

Suppose Dana has signed the Individual Contributor License Agreement v2.2 for k12-teacher-skills, the GitHub project owned and managed by Anthropic, PBC. She wants to send in two things: an edit she wrote to the `k12-lesson-prep` skill, and a document written by someone else.

*The edit.* This is her original work, intentionally submitted to Anthropic for inclusion in one of its products, so the agreement calls it a "Contribution." Section 6 (Support and Warranties) sets the terms on which she provides it. Unless required by applicable law or agreed to in writing, the edit comes on an "AS IS" basis with no express or implied warranties or conditions of any kind. Title, non-infringement, merchantability, and fitness for a particular purpose are named among the disclaimed warranties, and the list is given without limitation. If a question about the edit reaches her later, the same section leaves support up to her: she may give it free, give it for a fee, or not give it, since support is expected only as far as she wishes to provide it.

*The other author's document.* Because Dana did not create it, Section 7 (Third-Party Work) applies. It allows her to submit the document to Anthropic, kept separate from any Contribution such as her edit. She sets out the complete details of its origin and of every license or other restriction she is personally aware of, a category that includes but is not limited to related patents, trademarks, and license agreements. She also marks the document conspicuously with the wording "Submitted on behalf of a third-party: [named here]", naming the third party in place of the bracketed text.